New instructions for Claude in a dental-supply wholesaler's orders channel have been approved, and a developer is about to roll them out to Slack with Terraform. The only key on hand was issued with permission to read Claude Tag settings and nothing more.

That key is not enough for the rollout. Scopes are the permissions attached to an Enterprise Admin API key, and Anthropic's Terraform provider relies on two of them for Claude Tag:

- `read:claude_tag` is always needed.
- `write:claude_tag` is needed as well to apply changes.

The developer needs a key holding both scopes, placed in the `ANTHROPIC_API_KEY` environment variable where the provider reads it, before running `terraform apply`. These resources call the Claude Tag API, a beta available to Claude Enterprise organizations only.